Code written for the Claude API in PHP may create a value object first and then fill in its data through a method call, as in `(new Base64ImageSource())->withData('U3RhaW5sZXNzIHJvY2tz')`. The Anthropic PHP SDK supports this builder style, but as an alternative. The preferred approach supplies the values as named parameters in a single static call, for example `Base64ImageSource::with(data: 'U3RhaW5sZXNzIHJvY2tz', ...)`, where the dots stand for further parameters. That recommended call is the static `with` constructor.